An agent in Claude Managed Agents has generated a few charts and saved them in `/mnt/session/outputs/`, and the application needs an inventory of that session's work and nothing else. The request that produces it is `GET /v1/files?scope_id=...` on the Files API, where the filter restricts the listing to what that one session wrote to the directory. From the TypeScript SDK, the beta name `managed-agents-2026-04-01` accompanies the filter, and the method is `client.beta.files.list`:

```ts
await client.beta.files.list({ scope_id, betas: ["managed-agents-2026-04-01"] });
```